A session in Claude Managed Agents refers to an uploaded file by its ID, given as `file_id`. Obtaining that ID in Ruby takes two steps: load `pathname`, then wrap the local path in `Pathname(...)` and hand it to the upload call. The method is `client.beta.files.upload`, found under the SDK's beta namespace, and the path goes in its `file:` keyword.

```ruby
require "anthropic"
require "pathname"

client = Anthropic::Client.new
file = client.beta.files.upload(file: Pathname("data.csv"))
```

Keep `file.id` afterwards, because attaching the file to a session depends on it.